During month-end close, an accountant at a travel startup sees that the support workspace's ceiling for Claude API spending differs from the figure approved in the budget. The ceiling still exists; only the number seems to have moved.

The matching event in the Compliance API activity feed is `workspace_spend_limit_updated`. `GET /v1/compliance/activities` records it when the amount of a workspace-level API spend limit is changed, as opposed to the limit being created or deleted. An administrator filters with `activity_types[]=workspace_spend_limit_updated` and finds the entries for the relevant `workspace_id`. The optional `previous_limit_usd` and `limit_usd` fields give the threshold before and after the change. Both are in USD cents, so 50000 is $500. Changes to a member's Claude Code limit are a separate type, `workspace_member_spend_limit_updated`.